An astronomy club's C# program asks Claude to write observing guides. Its author keeps a saved login called `club` on disk and also has a personal `ANTHROPIC_API_KEY` exported in every terminal. He wants the club's login used without unsetting anything.

In C# SDK v13, what the code names wins. A client that is given a credential in code reads no credential environment variable and no profile on disk. Asking for a profile by name follows the same principle:

```csharp
AnthropicCredentials.Resolve(profile: "club")
```

This call now returns the credentials of the `club` profile when `ANTHROPIC_API_KEY` or `ANTHROPIC_AUTH_TOKEN` is set. The client searches the environment only if the code passes none of `ApiKey`, `AuthToken` and `ClientOptions.Credentials`. Pass just one of those three, because a second throws an `ArgumentException`.